**Rolling out tunnel edits through a manual sync**

Edit, sync by hand, then watch: that sequence deploys a change to one kind of Claude Enterprise MCP tunnel install. Watching begins with `kubectl -n mcp-tunnel rollout status deployment/mcp-tunnel` under the default install name. A new release adds a timing rule, since the chart must stay as it is until the upgrade's checks have passed. This is the Argo CD path, where both the edited values and the manual sync belong to the Application.